**`allowed_callers`, `cache_control` and `input_examples` on Claude tool definitions**

`allowed_callers` is an optional array accepted by custom, bash and code execution tool definitions in the `tools` parameter of the Claude Messages API. Four values are valid: `"direct"`, `"code_execution_20250825"`, `"code_execution_20260120"` and `"code_execution_20260521"`. `cache_control` is likewise optional on all three kinds of definition. `input_examples`, an optional array of objects, is accepted by custom tools and by the bash tool.

```json
{
  "type": "bash_20250124",
  "name": "bash",
  "allowed_callers": ["direct"]
}
```